Wiley Scholar Gateway, a connector for Claude, is presented in its Claude marketplace listing as a way for users to check claims against research. The listing states that it "enables you to verify that claims are backed with sourced research," and it ties that ability to a goal: ensuring that research done with Claude's assistance meets professional research standards.